**Programmatic tool calling as an efficiency lever for deep research**

Programmatic tool calling (PTC), in which Claude calls `web_search` and `web_fetch` from Python in a `code_execution` sandbox, is the single biggest efficiency lever for a deep-research agent on the Messages API. One question can issue 50+ fetches. Without PTC, the body of each fetched page lands in context. With PTC, Claude reads the pages in the sandbox and surfaces only what it needs. The June 25, 2026 Claude Cookbook harness, which tests `claude-sonnet-5-5`, calls it essential for deep research.